**We run on Azure and Kubernetes, and CI is GitHub Actions. Where does each one get the JWT that Claude's Workload Identity Federation expects?**

On most platforms it's already there for the workload to pick up. Workload Identity Federation exchanges a JWT signed by your identity provider for a short-lived Anthropic access token, and the usual places to find that JWT are:

- **Azure:** the Instance Metadata Service (IMDS).
- **Kubernetes:** a projected service-account token.
- **GitHub Actions:** its OIDC endpoint.
- **Google Cloud**, should you add it later: the metadata server.

All three of your environments therefore have a built-in way to obtain the identity token, which the Anthropic SDK then exchanges so the workload can call the Claude API.